**Q: I develop on Windows but my repos and toolchain are in WSL. I figured the Claude desktop app would run everything on the Windows side and trip over my paths. True?**

Not if you select the **WSL** environment. On Windows, the Claude desktop app's **Code** tab lists **WSL** in the environment selector, the first control in the row under the prompt box. Choosing it runs the Claude Code session inside a WSL 2 distribution. Claude Code, its tools, and git all execute on the Linux side and use native paths. The option is specific to the Windows app and to WSL 2 distributions. The selector's other choices are Local, Cloud, and SSH.